**My Claude agent goes heads-down for ages. It calls tool after tool and says nothing, and I'd love for it to check in now and then. How do I nudge it?**

Track the silence, then ask. In your agent code on Claude Platform, count the silent tool-calling steps, which are the steps where Claude calls tools without giving an update. Then send a turn-scoped system message, that is, a system message whose scope is a single turn, asking Claude for a progress update. The counting happens in your code, and the system message carries the request to Claude. Anthropic's thinking example "Reminding a quiet agent to send progress updates" covers this technique.